**Step one of the Claude monitoring loop: pick a metric**

The monitoring loop in Stage 6 of Claude Academy's AI-native SDLC playbook begins with choosing a single metric. The service owner or platform engineer makes the choice, and the metric should have a stable rolling baseline. The playbook's examples are CI test failure rate, post-deploy 5xx rate and PR cycle time. A deterministic script then watches that metric and invokes Claude when it breaches a control band, the range around its normal level.